When a feature is too large for a single release, a PRD (product requirements document) drafted with Anthropic's product-management plugin suggests how to phase it. The same part of the document lists dependencies on the work or releases of other teams, and records hard deadlines such as contractual commitments, events and compliance dates. The plugin's write-spec skill groups these three topics under the heading Timeline Considerations.